**StockPilot workshop: the `.claude/CLAUDE.md` file**

The `.claude/CLAUDE.md` file in the `agent-decomposition` folder of the GitHub repository anthropics/cwc-workshops holds instructions for Claude Code during StockPilot, Workshop W5 at Code with Claude 2026. It tells Claude Code that it is pairing with someone who came to learn the tool → skill → subagent decision framework by decomposing an inventory agent. That person will ask for edits, and the file says to make them while treating every edit as a teaching moment. The workshop materials are not maintained and do not accept contributions.